Before signing for an AI translation service, a museum's contracts officer has a short list of unknowns: who really builds the engine, where the text travels, and what becomes of it if the museum walks away. The vendor-ai-review skill in Anthropic's claude-for-legal repository (ai-governance-legal plugin) gives each unknown a core term. Subprocessors and model providers covers whether the vendor uses sub-vendors for the model, whether they are disclosed, and whose terms govern. Data residency covers where the customer's data is processed and where it goes for inference. Term and termination covers what happens to the data when the customer terminates and what the deletion timelines are. For each one, Claude is told to extract the contract's actual wording and compare it with the team's standard, acceptable fallback and automatic-no positions.